**I set `MAX_THINKING_TOKENS=8000` for Claude Code expecting it to cap thinking on any model, but nothing seems different. What am I missing?**

That variable doesn't work as a cap on every model. A value such as `8000` lowers the extended thinking budget only on models that have a fixed thinking budget:

```
MAX_THINKING_TOKENS=8000
```

Adaptive-reasoning models ignore any nonzero budget, so if your session runs on one of those, a value like `8000` has no effect. The control to use there is the effort level, which you lower with `/effort` or in `/model`. In short, the environment variable is an option for fixed-budget models, and effort levels are the tool for adaptive-reasoning ones.